**Briefing: the sample incident threads in anthropics/oncall-kit**

*What the repository is.* The On-Call Kit, published on GitHub as anthropics/oncall-kit, puts Claude in a team's incident channel. According to its README, Claude investigates when an alert fires and posts a first-pass diagnosis, a human decides what to do, and Claude then watches the fix land and records what was learned. The README also warns that the kit is a reference implementation, unmaintained and closed to contributions.

*Where the sample threads are.* The repository includes a directory, `test-fixtures/corpus/threads/`, that holds a corpus of incident threads serving as test fixtures (sample data for testing). `INC-2023.md` is one example.

*Whether the example is real.* It is invented, and the file says so in its heading:

```
# INC-2023 — 2026-05-21 (FICTIONAL — test fixture)
```

*What the example contains.* `INC-2023.md` is written as a chat transcript of one on-call incident. It opens with alerts-bot announcing a `runner-capacity` alert. A responder, Dan Kovac, then investigates with checks noted as read-only: the `runner.available` figure for each pool, the autoscaler's logs, and `kubectl get nodes | grep NotReady`. He also compares node image and driver versions with the last known good set. The root cause he names is a node pool exhausted during release week, and his fix is to scale the pool.

*How it ends.* The last message, stamped +28m, resolves the incident after reporting that metrics are back at baseline. The thread therefore moves through five stages: alert, read-only investigation, root cause, fix and resolution.